The Zoom Plugin's Phone troubleshooting guide has an entry titled "URI launch inconsistencies" for Zoom Phone. It says to confirm that the client is installed and signed in, that platform caveats are handled, and that the URI scheme is valid. The guide lists four valid schemes:

```
callto:
tel:
zoomphonecall://
zoomphonesms://
```

The Zoom Plugin is a partner-built Claude plugin in the anthropics/knowledge-work-plugins GitHub repository.